**Check approval before widening access to your app**

Letting outsiders use your OAuth app for signing in with Claude (beta) has two possible outcomes. For an app that Anthropic has approved, sign-in works for everyone within a few minutes. For one still unapproved, access narrows to test users, and your own members lose sign-in unless you add them as test users in that same save, 10 at most. The reason to open the app is that people outside your Claude Console organization are met with "Can't sign in to" and the app's name on Claude's approval page while **Who can link** is limited to your organization.